**What a custom channel must be able to do in the Python Agent SDK**

A custom channel to the Claude process has six jobs. It opens the connection (async `connect()`), sends raw JSON followed by a newline (async `write(data)`), and yields parsed JSON messages through an async iterator (`read_messages()`). It also reports whether sending and receiving are possible (`is_ready()`, returning a `bool`), closes the input stream, such as stdin for subprocess transports (async `end_input()`), and shuts down while freeing resources (async `close()`). These are the abstract methods of the Python Agent SDK's `Transport` class, a low-level internal API that future releases may change.